**`Agent` output with `status: "remote_launched"` (Python Agent SDK)**

`"remote_launched"` is the status of Claude Code's `Agent` tool output when the task was dispatched to a cloud session. In the Python Agent SDK, `taskId` identifies the dispatched task, `sessionUrl` links to the cloud session, and `outputFile` is the file path where the agent's output is written. The `description` and `prompt` keys give the task description and the prompt the agent runs.

```python
{
    "status": "remote_launched",
    "taskId": str,
    "sessionUrl": str,
    "description": str,
    "prompt": str,
    "outputFile": str,
}
```